The interactive PDF viewer in PDF Tools, a Claude marketplace plugin for Claude Desktop and other local MCP hosts, displays documents with page navigation, zoom, search, text selection and fullscreen. A sidebar lists the form fields along with their fill status. The viewer also includes visual page management, which lets a user reorder, rotate and remove pages before saving.